Priya builds a Mac note-taking app and keeps projects scattered across her home folder. She asks Claude Code to search her entire home directory for an old settings file, and nothing comes back from the app data folders under her Library directory, although she knows that copies exist there.

A change in Claude Code 2.1.333 explains this. On macOS, Claude's `find` and `grep` commands skip two folders when a search starts from above them: `~/Library/Containers` and `~/Library/Group Containers`. The Grep and Glob tools in the desktop app's Code tab follow the same rule. Priya's home folder sits above both locations, so her search passed over them. The skip is specific to macOS and is stated for searches that begin higher up the tree than those two folders.